A browser-based code editor shows Claude's suggestions word by word as they arrive. Its backend contains a custom decoder for AWS EventStream, written when the team adopted Amazon Bedrock's `bedrock-runtime` APIs. With a move to Claude Platform on AWS under way, the developer asks whether that decoder comes along.

It doesn't. Claude Platform on AWS, where Anthropic operates the stack, streams responses with SSE (server-sent events), the same format as the Claude API. The formats compare as follows:

- Claude Platform on AWS: SSE
- Amazon Bedrock `bedrock-mantle`: SSE
- Amazon Bedrock `bedrock-runtime` (InvokeModel and Converse): AWS EventStream

The editor's backend needs to read SSE in place of EventStream. Had the team started on `bedrock-mantle`, the streaming format would already match, and the migration work would lie in the base URL, SigV4 service name, model IDs and `anthropic-workspace-id` header.